**Q: There seem to be a lot of certificate rules for MCP tunnels in Claude Enterprise. How do I work out which ones are my problem?**

Start with scope: the requirements apply to your own certificates. They then divide into two sets.

The first set covers the certificate authority (CA). Most of its items, such as being a private, self-signed root, name no option. A few apply to one certificate option only. "Your own CA" requires an ECDSA key with no passphrase and more than 90 days of remaining validity. "Your own server certificate" allows RSA (2,048 bits or larger) or ECDSA.

The second set covers the server certificate, including its files, issuer, key, and Subject Alternative Name. It applies only when you issue the server certificate.